Viewer, Commenter, and Editor are the three access levels for a shared Claude artifact, and each builds on the one before. A Viewer can open the artifact and read its comments, and can export most shared docs as Word, PDF, Markdown, HTML, or plain text, even when invited from outside your organization. A Commenter has all Viewer abilities and can also add comments and download any files the artifact offers. An Editor has all Commenter abilities and can also make changes.